**The `READY` column and the two log conditions on Helm**

`READY` is the column of `kubectl get pods` output that supplies the first of three conditions for verifying a Claude Enterprise MCP tunnel on Helm. Each gateway pod has to show `2/2` there. The other two conditions come from the tunnel client's log: your route names are listed in the `relay authenticated` lines, which show that Anthropic accepted the connect token, and the log has no `at capacity` line. All three must hold after a forward proxy setup.